**Research, prep and documentation help for advisors**

Research, preparation and documentation take up much of a financial advisor's time and pull the advisor away from work with clients. Anthropic set out to help with those three kinds of tasks by releasing a suite of connectors and workflow skills: the connectors give Claude access to systems advisors use, and the skills apply that information to advisory tasks. The suite is called Claude for Financial Advisors.